# Test Plan: What to Assert About Thinking in a Claude Tool Loop

Automated tests for a Claude API agent should separate behavior that is fixed from behavior that Claude decides per request.

## Safe to assert

- **Tampered history fails.** Edit, reorder, or drop some blocks from a run of thinking blocks in the assistant message, return the tool result, and expect a 400 error.
- **Extended thinking precedes the first call.** This deprecated type always thinks there. After a tool result, it thinks only with a beta.
- **Reasoning has a known location on certain models.** Any reasoning between tool calls is placed in thinking blocks on Claude Opus 5.6, 5.5, 5, 4.8, and 4.7; Claude Sonnet 5.6 and 5.5; Claude Fable 5.2, 5.1, and 5; and Claude Mythos 5.2, 5.1, 5, and Mythos Preview.

## Unsafe to assert

- **A thinking block in each response.** Adaptive thinking appears before the first call when the request needs it and after a result when the result needs it, on all models that have it. A request that just processes results can skip thinking even at `xhigh` or `max` effort. The first request after user input typically carries most of the reasoning.
- **An error when `redacted_thinking` is dropped and `thinking` is kept.** The turn is incomplete, and a 400 error is possible but not certain.

## Faults that a status code won't reveal

Two mistakes need checks in your own code. Dropping every thinking block loses Claude's reasoning even when the request succeeds, so compare the message you send with the one you received. Changing `thinking` between a call and its result returns no error. That request is served with thinking off, blocks that would invalidate the turn can be stripped, and cached messages miss. Assert that the setting stays constant until the turn finishes.